**Q: Remote MCP server, Python Agent SDK. Can I give just the URL? And where do headers go?**

The URL alone isn't enough; include `type` too. The Claude Agent SDK for Python has two URL-based config types, `McpSSEServerConfig` and `McpHttpServerConfig`. Each requires `type` and a `url` string. Set `type` to `"sse"` for the first and `"http"` for the second. Headers go in the optional `headers` key, a `dict[str, str]`, which both types accept.

```python
sse_server = {"type": "sse", "url": "https://example.com/sse"}

http_server = {
    "type": "http",
    "url": "https://example.com/mcp",
    "headers": {"X-Team": "search"},
}
```

The two shapes differ only in the value of `type`. Unlike the stdio config, where `type` may be omitted, both of these need it.